`ZOOM_VIDEO_SDK_KEY` and `ZOOM_VIDEO_SDK_SECRET` are the two values a backend must use to sign Zoom Video SDK tokens, according to the Video SDK Token Contract Test Spec in the partner-built Zoom plugin for Claude. Both come from server config. The spec lists this among its required backend assertions, together with a related one: the response that delivers the token must not expose secret material.